`forward-proxy-ca.crt` holds two certificate authorities (CAs) at exactly one time: ahead of a change to your forward proxy's CA. For Claude Enterprise MCP tunnel stack images built for a forward proxy, put the old and the new certificate in the file together, build the images, pin the digests, and apply the change before the CA switches. Once the proxy's CA has changed, keep only the new certificate in the file, then build, pin, and apply a second time.